After a Claude Code agent team wraps up, a front-end developer keeps finding that the bundled file `./dist/output.js` was never produced, because a teammate edited the code and stopped without building.

A `TeammateIdle` hook closes the gap. Claude Code runs it whenever an agent team teammate is about to go idle after finishing its turn; the event supports no matchers and fires on every occurrence. This script tests for the file:

```bash
#!/bin/bash

if [ ! -f "./dist/output.js" ]; then
  echo "Build artifact missing. Run the build before stopping." >&2
  exit 2
fi

exit 0
```

When the artifact is absent, the script writes its message to stderr and exits with code 2. The teammate receives that message as feedback and keeps working. Once the file exists, the script exits with 0 and the teammate is allowed to go idle.